`content_block_start` and `content_block_stop` mark the two ends of a text block in a Claude Messages API stream of Server-Sent Events. The opening event describes a block of type `text` whose `text` is still an empty string. Between the two markers, `content_block_delta` events supply the text, each through a `delta` object with `"type":"text_delta"` and a `text` field. The JSON data of the three events looks like this:

```
{"type":"content_block_start","index":0,"content_block":{"type":"text","text":""}}
{"type":"content_block_delta","index":0,"delta":{"type":"text_delta","text":"Hello"}}
{"type":"content_block_stop","index":0}
```